**Everything we run is already in Terraform, and I'd rather not add a pile of Python scripts. Is calling the Bundle API the only route for Claude Tag?**

No. Teams that already use Terraform can manage Claude Tag with Terraform.

There is a second alternative worth knowing. A Bundle is a named set of access, like repositories and plugins, that Claude uses in the Slack channels or workspaces where it is attached. When the goal is only to give instructions to one channel or one workspace, change Claude Tag settings instead of using a Bundle. Bundles fit when the same access spans several channels or the instructions belong to a set of tools. The Claude Tag API is in beta and limited to Claude Enterprise organizations.